`response.parsed_output` holds the parsed result of a structured outputs request in the Claude Python SDK. Structured outputs make the response follow a schema sent with the request. The attribute is read after calling `client.messages.parse(...)` with `output_format` set to a Pydantic model, as in this request to `claude-opus-5-6`:

```python
import anthropic
from pydantic import BaseModel


class Invoice(BaseModel):
    invoice_number: str


client = anthropic.Anthropic()

response = client.messages.parse(
    model="claude-opus-5-6",
    max_tokens=4096,
    output_format=Invoice,
    messages=[
        {"role": "user", "content": "Extract invoice data from: Invoice #12345"}
    ],
)

print(response.parsed_output)
```